Fatima's game studio repository depends on a custom git filter, a small program that git calls by name while checking out files. It works in her own terminal. Yet when Claude Code created a separate working copy for her, git could not find the program.

The likely cause dates from Claude Code 2.1.326, released November 16, 2026. That version changed worktree creation, `/teleport` and IDE checkouts to run git with a stricter `PATH`, the list of folders searched for programs. A git filter or helper may need its full path as a result. Fatima should edit the git configuration that names her filter, replacing the bare program name with its complete location on disk. The same fix is worth trying if the symptom appears during `/teleport` or an IDE checkout, since all three operations were covered.